William Grant & Sons, whose distilleries produce Grant's whisky and Hendrick's gin, adopted Resolve, IFS Nexus Black's AI assistant built on Claude, after completing a major expansion at its facility on Scotland's west coast. Before Resolve, fragmented data meant technicians had to react to problems instead of preventing them. Of all repairs, 38% were reactive, which led to costly downtime.